`SummaryIndexedVectorDB.load_data(data_file)` is the Python method that builds the Level 2 index in the Claude Cookbook guide to retrieval augmented generation (RAG), published July 2, 2024. For every document chunk in the JSON file, it joins three fields into one string: the chunk heading, the original text and a summary that Claude generated earlier. Blank lines separate the parts, and the combined string is what Voyage AI embeds.

```python
texts = [
    f"{item['chunk_heading']}\n\n{item['text']}\n\n{item['summary']}" for item in data
]  # Embed Chunk Heading + Text + Summary Together
```